Marcus is writing a short handover note for the volunteer who will take over social media at an animal shelter. He wants to list exactly what the Claude plugin they use can do, by name, so the newcomer knows what to ask for.

The Metricool Social Media Management plugin, made by Metricool Software S.L., includes three skills. The first, `metricool-get-started`, sets up Metricool, checks the connection and schedules a first post. The second, `metricool-insights`, reports how the accounts did over the last 30 days on every connected network. The third, `metricool-best-time`, gives the best days and hours to post on each network. Marcus's note can be three lines, one per skill, plus a reminder that all three work through the Metricool connector and a Metricool sign-in.